Priya is a product owner whose team tracks its work in an OpenText delivery product. After each planning meeting she spends an hour finding old tickets, filing new ones and correcting details by hand, and she would like her AI assistant to help with that work.

The plugin for this is OpenText SDP, which is listed on the Claude marketplace. Its listing describes its purpose as follows: "Connect AI assistants to OpenText delivery products to securely search, create, and update work items and delivery data." Those three verbs match Priya's three chores. Searching covers finding the old tickets, creating covers filing the new ones, and updating covers the corrections.

To get started, Priya opens the OpenText SDP page at claude.com/marketplace/plugins/opentext-sdp and uses its "Add to Claude" link, which opens in a new tab.